Java teams that build with Gradle and want to send requests to the Claude API need a single dependency line. That line uses the `implementation` configuration and identifies version 3.24.0 of Anthropic's Java library. The library is the Anthropic Java SDK, published by the `com.anthropic` group under the artifact name `anthropic-java`:

```groovy
implementation("com.anthropic:anthropic-java:3.24.0")
```